The default for `injection_location`, the setting that chooses whether a secret is substituted into request headers, bodies or both, depends on where a Claude Managed Agents `environment_variable` vault credential is created.

| Created through | Default result |
|---|---|
| API, with the field omitted entirely | `header` and `body` both enabled |
| Console | header-only |

A credential made in the Console therefore does not substitute the secret into request bodies unless body injection is turned on.